A covered upload on claude.ai can pause after a member attaches it, because it's waiting for a verdict from the organization's AI security server. By then, Anthropic has checked the size limit, read the sensitivity labels and sent the server a request known as a file frame, in that sequence. The time allowed for the answer is set in **File verdict timeout (ms)**. This is the file check flow of Inference hooks (Claude Enterprise beta), and it assumes that **Check files** and **Enforce verdicts** are both on, shadow mode isn't in effect, and the upload falls inside the rollout percentage.